Ingrid, a QA tester at a tutoring startup, has a fresh access token and wants a fast way to see whether it really works before she files a bug.

Two quick probes in the REST API runbook of the partner-built Zoom plugin (in Anthropic's knowledge-work-plugins repository) do this. The first validates the token's account context. The second lists the current user's meetings as a quick schema check. Both send the token as a bearer header:

```bash
curl -X GET "https://api.zoom.us/v2/users/me" \
  -H "Authorization: Bearer $ZOOM_ACCESS_TOKEN"

curl -X GET "https://api.zoom.us/v2/users/me/meetings?page_size=30" \
  -H "Authorization: Bearer $ZOOM_ACCESS_TOKEN"
```

The runbook's expected result is JSON with HTTP 200, or clear JSON error codes. An HTML error page is not an expected result, so Ingrid looks at the format of each response as well as its status.